Users of a home-networking help chat ask simple things like why a router light is blinking, and Claude Opus 5 replies with long explanations and many caveats. The developer has been trimming replies in code, which sometimes cuts off the useful part.

A short conciseness instruction in the prompt is effective for Claude Opus 5, whose default user-facing responses run longer than prior Opus models'. For a user-facing multi-turn product like this chat, the instruction can read:

```text
Keep responses focused, brief, and concise. Keep disclaimers and caveats short, and spend most of the response on the main answer. When asked to explain something, give a high-level summary unless an in-depth explanation is specifically requested.
```

This wording asks for short caveats and a summary by default, and it leaves room for a full explanation when a customer specifically requests one.